`"customEndpoint"` is a value for `allowedProviders`, the managed setting (Claude Code v2.1.285 or later) that lists the services a machine may reach Claude through. It covers the Anthropic API or a cloud provider's API sent to another host. An example is an LLM gateway named by `ANTHROPIC_BASE_URL` or by a provider's endpoint variable such as `ANTHROPIC_BEDROCK_BASE_URL`. Listing the value isn't sufficient alone: Claude Code admits such a session only for the exact value that a managed `env` block pins.